# Inside and outside `AnthropicException`: a comparison

The Anthropic SDK for C# derives everything it throws on its own behalf from `AnthropicException` (`Anthropic.Exceptions`), which lets one catch clause cover the family. The repository's `CLAUDE.md` also lists types that are deliberately outside it, and that clause does not catch them. The table compares some members of the family with the outsiders.

| Situation | Type | In the family? |
|---|---|---|
| Data doesn't fit the models | `AnthropicInvalidDataException` | Yes |
| Client-side configuration problem | Plain `AnthropicException` | Yes |
| A family of failures that deserves its own type | A feature-specific subclass such as `WorkloadIdentityException` | Yes |
| Argument error at a public entry point | `ArgumentNullException`/`ArgumentException` | No |
| Operation a platform client can't offer | `NotSupportedException` | No |
| Cancellation or client-side timeout | `OperationCanceledException`/`TaskCanceledException` | No |
| A tool signals an error result | `BetaToolError` | No |

`AnthropicInvalidDataException` is the type that hand-written code in the SDK throws most. It covers JSON that won't deserialize, a failed `Validate()`, an absent required field, and a wire shape that a helper can't interpret.

The plain base type comes with an actionable message. A platform client that can't resolve a region, a workspace or credentials is the example given. A platform client thus appears on both sides of the line: unresolved configuration falls inside the family, while an unavailable operation falls outside it.

`BetaToolError` differs from the other rows because it isn't a failure. A tool implementation throws it as a signal, and the tool runner then returns `is_error: true` content to the model.